**Folders where Claude Code's `acceptEdits` mode still asks**

`acceptEdits` mode lets Claude edit files without asking, yet a write inside `.vscode`, `.idea`, `.husky`, or `.devcontainer` produces a prompt. The same holds for `.git`, `.config/git`, `.cargo`, `.yarn`, and `.mvn`, and for `.claude` apart from a few exceptions. Other modes differ: `dontAsk` denies these writes, `auto` hands them to its classifier model, and `bypassPermissions` allows them. These ten folders are among Claude Code's protected directories.